`spawnSandboxed()`, the method that starts commands under the experimental MXC backend of the Anthropic Sandbox Runtime (srt) on Windows, takes the same `commandId` and `commandText` as the options of `wrapWithSandboxArgv()`. Per-command network lists and violation attribution therefore work as on the other backends. Each call checks its own policy with MXC's probe first and throws `backend_unsupported` if the host cannot enforce all of it. Nothing falls back to a weaker policy or to srt-win, the default Windows backend.